# Deleting a Message Batch in the Claude API

The Message Batches API in the Claude API includes a method for removing a Message Batch. The method is an HTTP DELETE request sent to this path:

```
DELETE /v1/messages/batches/{message_batch_id}
```

The segment in braces is the path parameter `message_batch_id`. It is a string, and it holds the ID of the Message Batch to remove, such as `msgbatch_013Zva2CMHLNnXjNJJKqJ2EF`.

Timing limits when the method can be used. A Message Batch becomes eligible for deletion only after it has finished processing. If a batch is still in progress and you want it gone, cancellation comes first; deletion is not a way to skip that step.

Two headers are listed for the endpoint, and both are optional strings: `anthropic-version` and `anthropic-workspace-id`.

When the deletion succeeds, the Claude API answers with HTTP status 200 and a `DeletedMessageBatch` object. That object has three fields: `type`, `message_batch_id`, and `id`, the last of which is deprecated. A typical response body reads:

```json
{
  "id": "msgbatch_013Zva2CMHLNnXjNJJKqJ2EF",
  "message_batch_id": "msgbatch_013Zva2CMHLNnXjNJJKqJ2EF",
  "type": "message_batch_deleted"
}
```

The `type` field states what kind of object was deleted. For Message Batches its value never varies: it is always `"message_batch_deleted"`.